A tech lead named Amara runs the payments team in a repository that many teams share. Her team has its own rules for reviewing changes, and she wants them applied to code in her team's part of the tree.

Claude Code 2.1.334 added folder-level REVIEW.md support to `/code-review`, the command that reviews code. Local reviews now also follow REVIEW.md files in the folders above a committed change.

Amara writes her team's rules in a file named `REVIEW.md` and places it in her team's folder. When a teammate commits a change beneath that folder and runs `/code-review` locally, the review follows the file too. Two conditions apply: the support covers local reviews, and the folders that count are those above a committed change.